**Which log line tells me the self-hosted Claude Managed Agents server has started under Docker Compose? I don't want to stare at scrolling output.**

Watch for a line containing `msg="cma-server listening"`. Working from the release archive's `compose` directory, with `.env` in place, build and start the stack and then follow the server's log:

```bash
docker compose up --build -d
docker compose logs -f cma-server
```

The first command builds the stack and starts its containers. The second follows the log of `cma-server`. When the listening line shows up, press Ctrl+C to stop following the log. After that, check readiness with `curl -s http://127.0.0.1:8400/cma-server/readyz`, which answers with `"status":"ready"` on a ready server.